A law student who says "run me 10 Evidence questions" or "let's do 5 questions on Contracts", or types `/law-student:session Evidence 10`, is asking for a fixed number of questions on a single subject. The outcome feeds the study plan: performance is tracked and recorded in the `session_history` section of `study-plan.yaml`, which lets the plan adjust. This is session mode, invoked as `--session <n>`, in the bar-prep-questions skill of Anthropic's claude-for-legal law-student plugin.